# Claude Tag Bundles in the Anthropic Terraform provider

The Anthropic Terraform provider manages an Anthropic organization and its Claude Managed Agents resources as code. Its only official source address is `anthropics/anthropic`. The provider is in public beta, and Anthropic warns that continued development may bring breaking changes that require updates to a configuration.

Among its data sources, the Terraform blocks that read information, is `anthropic_beta_claude_tag_bundles`. It returns Claude Tag Bundles through an attribute called `items`. The schema types `items` as an Attributes List and marks it read-only, so a configuration reads its contents and does not assign them.

## The shape of one item

Every entry in `items` describes one Bundle with six attributes. All six are Strings, and all six are read-only:

- `id`
- `display_name`
- `description`
- `instructions`
- `created_at`
- `updated_at`

The last two are times. `created_at` records when the Bundle was created, and `updated_at` records when the Bundle was last changed.

## What `instructions` carries

The `instructions` attribute is the one addressed to Claude. It holds text that is added to the instructions of every session that can use the Bundle. Its reach is therefore set by which sessions are able to use that Bundle. A Bundle is not required to have such text, and when it has none, `instructions` is null. A configuration that reads this attribute from `anthropic_beta_claude_tag_bundles` should be written to accept both a string and a null.